**Q: I'm nervous about surprise bills. If my script blows through the monthly API credits, does the overage get added to my Claude Max subscription?**

No, usage is never charged to your Claude plan. When the monthly API credits from a Max, Ultra, or Team plan run out and the linked Claude Console organization has no other credits, API requests simply stop until your next monthly credits arrive. If you'd like to keep going before then, buy credits or turn on auto-reload in the Console, and usage will draw from those. Organizations invoiced through Anthropic sales work differently: their usage beyond the credits is billed as usual.